Links to the Claude Console land in whichever Anthropic organization the browser session belongs to, which may be the wrong one for Claude Models on Google Cloud (Anthropic managed). To reach the right one, start at Claude Platform in the Google Cloud console, pick the project, choose **Anthropic managed**, then click **Open Claude Console**. Verify the result at **Settings** > **Organization**, where your project's number (the number, rather than the project ID) should appear as **Google Cloud project number**. Seeing no such row probably means a different organization is open.